Stating the goal and the final output while leaving the approach to the model is the prompting style that Anthropic illustrated with a demo project. The request contained no instruction to think hard and no mapping of files to theories. It read, roughly and in part: "Everything I have is in the uploaded folder. Please test each of the four theories against the data and tell me which ones hold up." The theories were leadership's explanations for slowed revenue growth at a hypothetical retail company, and the model was Claude Opus 5.5 at Medium effort.